`max_tokens` on the Claude API's advisor tool caps how much the advisor model can output in each call. It is set on the advisor tool's definition in the request's `tools` array, at this path:

```
tools[].max_tokens
```

The cap reduces latency and output token cost for workloads that don't need full-length advisor responses. Support was added on June 2, 2026.